`prospecting` is a skill in the Humantic AI plugin for Claude, made by Humantic AI, Inc. It builds a short, ranked list of accounts and people to work this week, and every name on the list has a specific reason to reach out attached. The skill is meant for requests such as a seller asking "who should I prospect this week".